**One large turn, and the earlier entry is out of reach**

An agent appends 25 separate text blocks to its Claude API conversation in one turn. The automatically placed breakpoint now sits more than 20 positions past the previous cache entry, which may therefore go unfound. Had the turn added 25 back-to-back `tool_result` blocks, they would have counted as a single position, and the same holds for back-to-back `tool_use` blocks. Explicit `cache_control` markers are the appropriate tool for the first case. The limit at work is the 20-block lookback window.